A clinic operations analyst, Yusuf, has five questions to show visually: how visits moved month by month, which department is busiest, how visits split across four insurance types, how that split changed over the year, and how visit volume compares with the no-show rate. The `/build-dashboard` skill in the `data` plugin of Anthropic's anthropics/knowledge-work-plugins repository pairs each kind of question with a chart type in Chart.js, the library it uses for all charts. A line chart shows time series trends, so it suits monthly visits. A bar chart compares categories such as departments. A doughnut chart shows composition when there are fewer than 6 categories, and his four types qualify. A stacked bar shows composition over time. A mixed chart, bar plus line, shows volume with a rate overlay, which fits visits against no-shows.